An organization that reads or changes its Claude Code managed settings through the Claude API works with three kinds of data: the mode and group order, the settings attached to each RBAC Group, and the default settings. Each kind has a matching resource among the beta organization endpoints, named `configuration`, `rbac_groups` and `rbac_group_default` respectively. All three share one base path:

```
/v1/organizations/claude_code/managed_settings/
```